A contractor wiring a marina's berth-booking tools to Claude has a sticky note with two blanks: the address to build routes under, and the secret for the connector. Both values are on one screen. For an MCP tunnel (the research-preview Claude Platform link to MCP servers in a private network), open the tunnel in the Claude Console and look at the **Connection** section of its detail page.

The **Domain** field holds the assigned value, in the form `abcd1234.tunnel.anthropic.com`. The routes of the marina's proxy are subdomains of it, so a berth server could be reached at `berths.abcd1234.tunnel.anthropic.com`. The **Token** field holds the tunnel token: the eye icon (**Show token**) fetches it, and the copy icon copies it for the secret store of the tunnel stack, the software running inside the marina's network.